**Telling an extraction model what to do about missing data**

A controller reviewing machine-extracted figures wants to know that every number came from the report itself. She also wants gaps marked, so that she does not wonder whether a blank means an oversight.

The Claude Cookbook recipe "Using Haiku as a sub-agent" shows wording she can borrow. In that Python example, Claude Opus 5.5 generates the prompt for Claude Haiku 5.5 sub-agents, model calls that each read one quarter's Apple earnings PDF. The sample prompt that Opus 5.5 produced includes this instruction:

```text
Extract only information stated in your document. Do not estimate or use outside knowledge. If something is missing, write "Not reported in this document."
```

The same sample tells a sub-agent holding a full-year document to label annual and year-to-date figures as such and adds, "Do not derive Q4 values yourself."